**Claude Enterprise: endpoint to drop one user from a group?**

*Admin API. Have the group ID and the user ID.*

Send a `DELETE` request with both IDs in the path:

```
DELETE /v1/organizations/rbac_groups/{rbac_group_id}/members/{user_id}
```

The base host is `https://api.anthropic.com`, and your Enterprise Admin API key needs the `write:rbac_groups` scope, which group `POST` and `DELETE` endpoints require. Look at where the group came from before you call it. A `scim` group, meaning one that your identity provider provisioned (`source_type: "scim"`), has its membership owned by that provider. For such a group, remove the person in the identity provider, because the Admin API cannot change it.